**Code review: a Claude Code `keybindings.json` carried over from an older setup**

The draft under review, written for a current Claude Code version:

```json
{
  "bindings": [
    { "context": "Chat", "bindings": { "ctrl+e": "chat:externalEditor", "ctrl+s": null } },
    { "context": "Doctor", "bindings": { "ctrl+e": "doctor:fix" } }
  ]
}
```

**Overall shape: approved.** The file is an object with a `bindings` array, and each block gives a `context` (where it applies) and a map of keystrokes to actions.

**`Chat` block: approved.** An action name binds the key, so Ctrl+E opens an external editor in the chat input. `null` unbinds the key, so Ctrl+S is released.

**`Doctor` block: remove.** The `Doctor` context and the `doctor:fix` action served the `/doctor` diagnostics screen before v2.1.205. They belong only to those earlier versions.

**Suggestion: add the optional fields.** Setting `$schema` to `https://www.schemastore.org/claude-code-keybindings.json` gives your editor autocompletion, and `$docs` can hold a documentation URL.

**On the planned blocks for dialogs.** Use the exact context names, several of which are easy to confuse:

- `DiffDialog` is diff viewer navigation, and `DiffPanel` applies when the diff panel is open.
- `ModelPicker` is the effort level in the model picker, and `EffortSlider` is the slider that `/effort` opens.
- `Select` means generic select and list components, `MessageSelector` is message selection in the rewind and summarize dialog, and `Attachments` is image attachment navigation in select dialogs.
- `Footer` navigates the tasks, teams, diff and artifacts indicators, and `Agents` is agent view (`claude agents`).
- `Scroll` handles conversation scrolling and text selection in fullscreen mode.
- `Settings`, `Tabs`, `Help`, `ThemePicker` and `Plugin` match the settings menu, tab navigation, help menu, theme picker and plugin dialog.